Denying a claude.ai upload before it reaches storage is possible for some of the files that members of a Claude Enterprise organization upload. The verdict, allow or deny, comes from the AI security server that belongs to the organization. The capability behind this is called File checks, and it belongs to Inference hooks. The Claude Platform release notes of December 4, 2026 listed it as a beta limited to Claude Enterprise organizations.